# Pre-launch checklist for a document assistant on Claude Platform

This checklist covers an interactive assistant that answers questions about equipment manuals in PDF form and looks up part availability.

- [ ] **Model capabilities are read in code.** Query the Models API for the model you plan to use. Each available model comes with `max_input_tokens`, `max_tokens` and a `capabilities` object, so the application can determine programmatically what the model supports.

- [ ] **Manuals are sent as PDFs.** PDF support lets Claude read more than the text: pictures, charts and tables are included, which matters for diagrams and specification tables.

- [ ] **Answers point to their evidence.** With Citations, each claim in an answer about your documents cites the exact passage that supports it.

- [ ] **Lookup tools are fully defined.** The stock lookup is a custom tool, so it needs a name, a description and an input schema. Claude requests the call, and your code must execute it and send back the result.

- [ ] **The tool handler accepts multiple calls.** Parallel tool use means that one response can contain calls to several tools. Test a question that involves both stock and shipping lookups.

- [ ] **The speed decision is made.** Fast mode produces up to 2.5 times more output tokens per second on supported models and is billed at premium pricing. Confirm that your model is supported and that the price fits the budget.

- [ ] **The two data residency controls are understood.** Inference geo concerns where model inference runs. Workspace geo concerns where data is stored at rest.